**Directory trust prompt and Claude Code mods**

The trust prompt is the question Claude Code opens with when you start an interactive session in a directory for the first time. Until you answer it, no mod (code a plugin adds through a hooks module) loads in that directory. To clear the block, start an interactive session there and accept the prompt:

```
claude
```